**Prompt caching beta in the Anthropic Python SDK**

Prompt caching entered the Anthropic Python SDK as a beta in version 0.34.0, released on 2024-08-14. The release had two listed features, and both concerned caching: the API gained the prompt caching beta, and the client gained streaming helpers for prompt caching.